**Q: We mapped our Okta groups to Claude roles and switched on Enable group mappings, but nobody gets a role when they log in. What might we have missed?**

Check whether the Okta SAML app has a Group Attribute Statement named "groups." Any organization that uses group mappings in Claude, whether through just-in-time (JIT) or SCIM provisioning with **Enable group mappings** turned on, has to add one. Its filter must include every Okta group that you map to a Claude role or seat type. When the statement is absent, sign-ins reach Claude with no group information, so users can't be assigned a mapped role. The consequence is worse under JIT with group mappings, where a user whose sign-in includes no mapped group is removed from the organization at their next login.